`lockedEffortLevel` was added to the `Settings` type in version 0.3.340 of the Claude Agent SDK for TypeScript. It is a managed setting, and it holds an effort level that people can't change. Its place is among managed settings, and TypeScript apps on 0.3.340 or later find the field declared on `Settings`.